Nadia is a solo founder about to ask Claude for an engineering spec of her inventory screen. She is unsure what to put in the request so that her contractor gets something useful.

The `design-handoff` skill, from the design plugin in Anthropic's GitHub repository anthropics/knowledge-work-plugins, gives users three tips.

First, share the Figma link, so that exact measurements, tokens and component info can be pulled. Second, mention edge cases: a question such as "What happens with 100 items?" helps Claude spec boundary conditions. Third, specify the tech stack, because a line such as "We use React + Tailwind" helps Claude give relevant implementation notes.

Following the tips, Nadia would run `/design-handoff` with her Figma URL, ask about a very long inventory list and state which technologies her contractor builds with.